Before a Claude API request leaves a Go program, two questions can be asked about a field: is it present at all, and was it deliberately set to `null`? The Anthropic Go SDK answers them with separate functions. Presence of any `omitzero` field, a union variant included, is checked with `param.IsOmitted(any)`. A `null` assigned through `param.Null[T]()` or `param.NullStruct[T]()` makes `param.IsNull` return true.

```go
// animal and p are illustrative values
param.IsOmitted(animal.OfCat) // check whether this union variant is set

p.Name = param.Null[string]()
param.IsNull(p.Name) // true
```